Remote Control in Claude Code syncs a conversation across devices by storing the session transcript on Anthropic servers. That storage is why Remote Control is disabled for Claude Code organizations on Claude for Enterprise once Zero Data Retention (ZDR) is enabled. Like the other features that need stored prompts or completions, it is blocked automatically at the backend level.